Eight cents per session-hour is the wrong number to budget with if AWS is the party billing the sessions. Anthropic's listed Claude Managed Agents rates don't apply in that arrangement, which is how the product works on Amazon Bedrock. Bedrock is also the lone exception to a broader rule: among partner-operated cloud platforms, no other one makes Claude Managed Agents available.